A consultancy maintains a Rust starter template for customer chatbots. Each customer buys Claude through a different cloud, so the template's README needs a list of what to switch on for each one.

The Anthropic Rust SDK (beta) ships a client per platform. Five Cargo features, which are optional parts of the crate, unlock six modules under `anthropic::platforms`:

| Feature | Module | Platform |
| --- | --- | --- |
| `bedrock` | `bedrock_mantle` | Amazon Bedrock (`bedrock-mantle`) |
| `bedrock` | `bedrock` | Amazon Bedrock (`bedrock-runtime`) |
| `aws` | `aws` | Claude Platform on AWS |
| `vertex` | `vertex` | Claude Models on Google Cloud (Google managed) |
| `google-cloud` | `google_cloud` | Claude Models on Google Cloud (Anthropic managed) |
| `foundry` | `foundry` | Microsoft Foundry |

The counts differ because `bedrock` covers two modules. To turn a feature on, run `cargo add anthropic --features <feature>`, then import the matching module. Watch the spelling for the Anthropic managed Google option: the feature has a hyphen and the module has an underscore.